Having an eval tells a team how well its Claude-powered app performs, but the eval alone does not make the app better. Two separate jobs are involved. The first, eval-building, produces the means of measurement. The second starts where the first ends: it assumes that the eval exists, holds it fixed, and changes the app's codebase round after round to shift a chosen number. This second job is hill-climbing, and `/claude-api hillclimb` is its entry point.